Composer, the Claude-powered AI agent on Vapi's voice agent platform, does more than set up agents. Within a chat thread it can search the web to fill in missing prompt details, provision a new phone number, and run a simulation against a proposed change. It can also analyze a transcript or compute fleet-wide metrics such as p95 latency.